Switching to a fallback model after a Claude API refusal might suggest cleaning certain blocks out of previous turns. A retry that redeems a token under the fallback credit beta must leave them alone: `messages` has to match the refused request, and the API deals with those blocks itself. The block types to keep are `connector_text`, `redacted_thinking` and `thinking`.